Rust is the exception among these Anthropic SDK languages: Python, TypeScript, C#, Go, Java, PHP and Ruby have client-side MCP helpers, and the Rust SDK has none. Those helpers convert between Model Context Protocol (MCP) types and Claude API types for a connection the developer manages. A Rust application can still use the tools of a remote MCP server by setting the `mcp_servers` API parameter, which belongs to the beta MCP connector on the Messages API.